**Q: What would "least privilege" concretely look like for an MCP tunnel deployment on Claude Platform?**

It shows up in two places: the network and the servers.

On the network side, the tunnel's proxy and cloudflared should be able to reach only the destinations listed in the tunnel's network requirements. How you enforce that depends on the deployment. Kubernetes uses NetworkPolicy, while a Docker Compose setup relies on host firewall rules.

On the server side, limit scope. Every MCP server should expose just the tools and data that its purpose calls for. A server meant for looking up build status, for instance, shouldn't also carry unrelated admin tools.

Both measures belong to the recommended hardening for MCP tunnels, which are in research preview on Claude Platform, alongside a narrow `upstream.allowed_ips` list on the proxy.